**Q: Beginner here. With async tools on the Claude Messages API, Claude replied with a text update and no tool call, so there's no `wait` to answer. Where does my finished job's output go?**

It goes in a new `user` message. After a `tool_result` with `status: "running"`, Claude can end its turn when it has something to tell the user: it says it and calls no tool. That's normal, and the work isn't over, because the call stays open until you send its final result.

Let the job finish, then add a message like this, using the original call's ID, and send the request:

```json
{ "role": "user", "content": [
  { "type": "tool_result", "tool_use_id": "toolu_01", "content": "227 passed, 1 failed: test_login" }
] }
```